**Can I just pull New York's Medicaid guidance down with curl?**

Not according to the state Medicaid policy checklist (`state-policy/STATES.md`) in the fraud-detection skill of Anthropic's anthropics/healthcare repository. Its New York row notes that requests made with curl, the command-line download tool, come back with 403 errors, the HTTP status for a refused request. The row gives the index as `https://www.health.ny.gov/guidance/ohip/medicaid/index.htm` on health.ny.gov and puts the size of the guidance at about 60 PDFs and roughly 2,500 pages. The loop that the checklist describes scrapes policy-PDF links in Chrome, and New York's row is marked complete with `[x]`.